**Skill shows Blocked. What now?**

*Claude Enterprise. Uploaded a skill, it says Blocked. Meaning?*

**Blocked** is the label for a **Failed** result in skill and plugin security scanning, the check for signs that a skill misuses its access. A banner on the skill states the reason if the scan recorded one, so you may not always see an explanation. The skill can't be used unless someone allows that version.

You have two routes. Change the files based on the banner's reason and upload again; identical files get the same result. Or, if you think the scan is wrong, ask an Owner, a Primary Owner, or someone whose custom role has **Libraries** set to **Can manage** to allow the version, which they can do where the banner shows that option.